A developer adds an automated code-review step to a build pipeline. The pipeline's identity token is fresh and properly signed, yet exchanging it for Claude API access yields `401 authentication_error`.

With Workload Identity Federation, a verified JWT must also satisfy the `match` block of the federation rule, which lists the claim values the rule accepts. A mismatch there produces this 401. Decoding the token held in `JWT` shows the claims:

```bash
jq -rR 'split(".")[1] | gsub("-";"+") | gsub("_";"/") | @base64d | fromjson' <<< "$JWT"
```

Each claim then gets compared with the rule. `subject_prefix`, which is checked against `sub`, is case-sensitive: a rule set to `repo:acme-corp/*` rejects a subject that begins with `repo:Acme-Corp/`. `audience` needs an exact element match, so when `aud` is an array, one of its elements must equal the rule's string exactly.